**Rate limits and overload errors keep hitting us. Will the new fallback beta header on the Claude API reroute those calls?**

No. Server-side fallback reacts to exactly one event: a refusal from a safety classifier. It is also opt-in per request. The header `server-side-fallback-2026-07-01` does nothing by itself, and a call to `beta/messages/create` falls back only when its body includes the `fallbacks` field:

```json
{
  "fallbacks": "default"
}
```

The field's reach ends at that single request. If one of your tools makes its own model call, that call isn't covered by the outer request's setting. The feature is in beta on the Claude API and on Claude Models on Google Cloud (Anthropic managed).